Chapter word counts at a book publisher live in an in-house production tracker. An engineer has built an editorial agent on Claude Managed Agents and declared a lookup function on it with `type` `"custom"`. Now he needs to know how his server learns that the agent wants a lookup, and how the answer gets back.

Managed Agents handles custom tools, which are the tools you define yourself, through a pair of events. When the agent calls the tool, the call arrives at his application as an `agent.custom_tool_use` event. For an allowed call, his code queries the tracker and replies by sending a `user.custom_tool_result` event. So the handler listens for the first event name and sends the second. This differs from the Messages API, where the same exchange uses `tool_use` and `tool_result` blocks. Custom tools work on all models in Managed Agents.